**A weekly job that worked for a year and then stopped**

Each Monday, a weather analytics firm's script adds a network rule for every new sensor feed, so that Claude can reach it. This week the script failed, although its own log shows only 462 additions.

The rules are domain entries in a Claude Tag Bundle, managed through the Claude Tag API (beta, Claude Enterprise organizations only). A Bundle takes new entries until it holds 500, and entries that people added count as well. A colleague's 38 manual additions filled the remaining space. Once the Bundle is full, `POST /domains` returns `400` with `domain_limit_exceeded`.

The script should count the paginated results of `GET /domains`, since its log covers only its own additions. Entries for retired feeds can be removed with `DELETE /domains/{domain_id}`, except those whose `read_only` field is `true`, which the API can't delete.